**Q: New to Claude Sonnet 5.5. What effort level should I begin with?**

Effort controls how much Claude Sonnet 5.5 thinks, and the starting point depends on your workload:

- **General work:** begin at `high`, which is the default on the Claude API.
- **Agentic coding and multistep tool use:** begin at `medium` when the task is well specified, and go up to `high` for harder or longer tasks.
- **Chat and other latency-sensitive work:** begin at `medium` or `low`. The higher the effort, the longer your user waits before the reply starts.

So `high` fits unless the workload is agentic or latency-sensitive. If you start lower for a chat product and the answers aren't good enough, raise the effort level.